**Q: Finance asked how big the gap really is between Haiku and the larger Claude models. Is it like half price?**

The gap is far wider than that. `claude-haiku-5-5` costs $0.10 per 1M input tokens and $0.50 per 1M output tokens on the Claude API. That is one fortieth of `claude-opus-5-6` ($4.00 / $20.00) and one twentieth of `claude-sonnet-5-6` ($2.00 / $10.00).

Tell finance the second half as well: the low price doesn't make it a general default. Choose `claude-haiku-5-5` only for simple, speed-critical tasks, such as labeling text positive or negative. Most tasks should default to `claude-opus-5-6`, and high-volume production workloads go to `claude-sonnet-5-6`.